Code runners aren't the only client-side tools that can hand Claude's own words back to the conversation. An error message that quotes what Claude sent does the same, and by default a URL inside it becomes eligible for Claude Platform's web fetch tool. Excluding one named tool therefore may not cover every case. To shut out all client-side results at once, give the `client_tool_results` key of `url_sources` the type `"none"`:

```json
{
  "tools": [
    {
      "type": "web_fetch_20250910",
      "name": "web_fetch",
      "url_sources": { "client_tool_results": { "type": "none" } }
    }
  ]
}
```